**Q: My understanding is that after changing prices or lot rules in TRES Finance, I'll be prompted to rerun cost basis. Correct?**

Correct. The tres-cost-basis skill in the TRES Finance plugin for Claude Code tells Claude to suggest triggering a cost basis recalculation after three kinds of change. The first is a bulk fiat edit (`bulkFiatEdit`), which overrides an asset's fiat unit prices across a date range. The second is creating a reevaluation (`createReevaluation`), which adjusts the fair market value of inventory lots at a point in time. The third is setting spec-ID rules (`setSpecIdRules`), which name the acquisition lot used for a specific disposal. In each case the instruction is to suggest the recalculation to you.